Contributors to a bird-sighting tracker often submit changes without checking them. The maintainer wants an assistant that can confirm the Python backend still passes its tests and the JavaScript front end still builds.

Development workflows are a common use of Claude's bash tool. She declares it once with the Python SDK:

```python
client = anthropic.Anthropic()

response = client.messages.create(
    model="claude-opus-5-6",
    max_tokens=1024,
    tools=[{"type": "bash_20250124", "name": "bash"}],
    messages=[{"role": "user", "content": "Check that the tests pass and the front end builds."}],
)
```

Two typical commands cover her needs: `pytest && coverage report` runs the tests and reports coverage, while `npm install && npm run build` installs dependencies and builds the project. Claude does not execute either one. It returns a `tool_use` block naming the command, and her application runs it and replies with a `tool_result`. Commands should be validated against an allowlist first and treated as untrusted input.